claude.ai organization settings (claude.ai/admin-settings) is where a Claude Enterprise organization defines its custom roles. The other origin of a custom role is provisioning by Anthropic. The Admin API treats roles from either origin as read-only: it catalogs them and the permissions each one grants. Those reads accept the `read:members` scope and work with an organization-level key. The catalog that comes back is limited to the organization's own roles.